**Only our longest-serving staff get `403` from self-hosted Claude Managed Agents** *New hires sign in through Microsoft Entra ID without trouble. The veterans, who are in piles of groups, are refused. Backwards, right?*

The number of groups is the likely cause. When a person belongs to many groups, Entra ID omits the `groups` claim from the token. The server picks roles from a token's groups, so that person matches no `roles` entry. A token that matches none gets `403`, logged as `token holds no role`.

Either of two fixes works. You can configure Entra ID to emit only the groups assigned to the application. Alternatively, assign app roles to people in Entra ID and have the server read those in place of groups, with this line in the issuer entry:

```yaml
groups_claim: roles
```